**Q: The draft from the employment-legal `policy-drafting` skill reads as finished, so I figure HR can post it to employees as is. Fair?**

No. This skill in Anthropic's claude-for-legal repository labels its output "Draft, not a policy in effect" and says not to publish or distribute it unreviewed. A licensed attorney, solicitor, barrister or other authorised legal professional in the relevant jurisdiction must review it, edit it as needed and take professional responsibility before rollout.

The skill gives two reasons. In several states, a published handbook policy can bind the company as a contractual promise. Wage, leave and accommodation policies are also routinely read against the employer.